The `endpoint_url` argument of `anthropic_telemetry_destination`, in the Anthropic Terraform provider, is the base URL of an OpenTelemetry collector. It may carry a path prefix such as `/otlp`. It should not include the per-signal path `/v1/traces`, since the API appends that path when it delivers. For a collector that accepts traces on some other path, the configuration should set `traces.endpoint_url` as well.